**Text you did not write can affect a Managed Agents tool decision**

Imagine that an MCP server's response in a Claude Managed Agents session contains a line claiming a command is fine to run. The server does not regard that line as the developer's intent, and the same holds for a tool result, a fetched webpage or a message passed between session threads. It can still read the line, which may influence its decision, possibly toward letting the call run. This applies to tools governed by the `auto` permission policy, where the server evaluates each call.